Creating an ElevenAgents voice or chat agent from Claude, and later removing it, corresponds to the tools `agents_create` and `agents_delete`. Drafts are covered by `agents_create_draft` and `agents_delete_draft`. Four more create tools address branches (`agents_create_branch`), deployments (`agents_create_deployment`), tests (`agents_create_test`) and tools (`agents_create_tool`). These eight names are part of the tool list that the Claude marketplace shows for the ElevenLabs plugin.